**Network path problems between the Agent Proxy and Anthropic**

A device that strips headers or query parameters, or a proxy machine with no route to the Anthropic API, is the first thing to rule out when session requests through Claude Code's self-hosted Agent Proxy fail to get to Anthropic. After those two checks, the `API:` line of `claude self-hosted-agent-proxy doctor` is the next source of evidence. The error that calls for this sequence is `proxy unavailable: the Anthropic API could not be reached`.